**How do I get the Claude Code VS Code extension to trust our TLS-inspecting proxy? Can I just write ~/certs/ca.pem somewhere?**

A path with `~` won't do; it has to be the full path. You need extension version 2.1.307 or later and the proxy's root CA certificate in PEM format, which your IT team can supply. Set `NODE_EXTRA_CA_CERTS` in the `env` block of `~/.claude/settings.json`:

```json
{
  "env": {
    "NODE_EXTRA_CA_CERTS": "/etc/ssl/certs/example-ca.pem"
  }
}
```

Windows paths need every backslash doubled, like `C:\\certs\\example-ca.pem`. For a window connected to WSL, an SSH host or a dev container, both the certificate file and the setting belong on that system. Then run **Developer: Reload Window**.